**My understanding is that Claude Code's /eval-builder runs /code-review against the latest version of the repository and scores whatever it finds. Have I got the mechanics right?**

No, it looks at your history. `/eval-builder` first helps you build a test set from old pull requests that introduced bugs you later fixed. It then runs `/code-review` on each pull request as it was at merge time, when the bug was being introduced. Finally, it reports which of those bugs `/code-review` would have caught. The test cases are therefore real bugs from your own repository's past, reviewed in the state they were merged. Anthropic announced the command in beta in Claude Code on December 14, 2026.